**Identifying which Purview label was blocked or unblocked**

To trace a change in an organization's blocked-label list back to a specific Microsoft Purview sensitivity label, a reader of the Claude Compliance API feed gets two identifiers, and both are always present. One is the label's own ID in Microsoft Purview, stored as `label_id`. The other is the directory (tenant) ID of the Microsoft Entra tenant the label belongs to, stored as `entra_tenant_id`. They appear on activities of type `org_purview_sensitivity_label_updated` from `GET /v1/compliance/activities`.